**Q: We built our eval a while back and haven't touched it. Now our Claude API app gives a library version that I checked and know is right, yet the grader fails it. Is the model regressing?**

This sounds like staleness in the answer key. Cases that reference live facts, such as prices, dates, API responses or library versions, depend on gold answers (the expected outputs) that were true when someone wrote them. Once the fact changes, a currently correct answer gets marked wrong against the stale key.

Go through the cases that touch live facts and find out when their gold answers were last verified. An unchanged eval can drift out of date this way, so check the key before blaming the model for those failures.